**Submitted a Message Batch with my team's key, then tried to check it with a key from another workspace. No access. Bug?**

That's expected on Claude Platform. Message Batches created through the Batch API are scoped to a workspace, and a request can reach only resources in the one workspace it runs in. Your second key runs its requests in a different workspace, so the batch is out of its reach.

Check the batch with a request that runs in the workspace where it was created. The same rule covers files created through the Files API and Skills created through the Skills API. To confirm where a request landed, read the `anthropic-workspace-id` response header, which holds the `wrkspc_` ID that the credential resolved to.